# Worked example: a countdown reminder that must stop counting

A research agent on Claude Opus 5.6 tells the model how much context it has left after each tool round. It uses turn-scoped system messages in the Claude Messages API, which are in beta behind the `mid-conversation-system-clear-at-2026-08-21` header. Such a message reaches the model until a later user message appears, and then it is cleared.

After round one, the Python code formats the text a single time and stores the result:

```python
messages.append({
    "role": "system",
    "clear_at": "next_user_message",
    "content": f"About {remaining} tokens of context remain.",
})
```

Suppose the stored text reads "About 80000 tokens of context remain." Round two adds an assistant turn, a user message of `tool_result` blocks, and a fresh reminder that says 72000.

**The old reminder.** It still says 80000 and is sent unchanged. Recomputing it, deleting it, or altering its `clear_at` value would each be an edit to history. On models with preserved thinking, every thinking block after the edit fails the prefix check, and the request can receive a 400 error.

**Its price.** Keeping the stale figure costs nothing. A cleared message adds no input tokens to the response's usage or to a token count, and the model no longer receives its text.

**The cache.** The agent put `cache_control` on the last `tool_result` block of round one, the turn that the first reminder followed. On the round-two request that breakpoint still matches, and so would any earlier one. Of the content already in the conversation, only the single assistant turn between the cleared reminder and the new user message is reprocessed.

A timestamp in a reminder gets the same treatment as the token figure: format it once and resend the original string.